**Can I set `PATH` or `NODE_OPTIONS` in my plugin server's `env` block? I'm submitting to the Claude plugin directory with a lockfile.**

No to both. The directory has two lockfile forms for pinning the packages a plugin's server runs: the npm form, which starts an MCP server with `npx` and a committed `package-lock.json`, and the Python form, which uses `uv run` and a committed `uv.lock`. In either form, keep these out of the server's `env`:

- `PATH`
- any variable whose name starts with `NODE_`, `NPM_CONFIG_`, `BUN_`, `UV_`, or `PYTHON`

`NODE_OPTIONS` falls under the `NODE_` prefix. The whole list applies to both forms, so a Python server can't set `NODE_` variables and an npm server can't set `UV_` ones.